**Q: I've built agent pipelines before, and something puzzles me about the Ralph Loop plugin. If it sends the identical prompt each time, how does anything get better?**

The prompt stays fixed, but the project does not. In the Ralph Loop plugin for Claude Code, the prompt never changes between iterations, while Claude's previous work persists in files. Every new iteration sees the modified files and the git history, so the same instruction is applied to a different starting state on each pass. The plugin's README calls this a "self-referential feedback loop" and says that Claude autonomously improves by reading its own past work in files. Progress therefore comes from what has accumulated in the files and git history.